**Artifact links in our export won't open**

*Clicked an artifact link from our Claude organization export and it failed. Why, and how do I keep a real copy?*

Check three things. First, you must be signed in with an active Claude account that has access to that artifact. Second, the artifact has to still exist, since a link won't open once the artifact is no longer available. Third, links don't open while artifacts are turned off or unavailable for your organization. The organization data export, run by a Team or Enterprise Primary Owner, gives you links to artifacts, not copies of them. To keep your own copy, open the artifact and then export or download it, if that option is available.